**Leaf version `0x02`**

Version `0x02` is a leaf schema of the Access Transparency transparency log (beta, read through the Claude Compliance API), where a leaf records one event. It keeps the 11 required fields of version `0x01` and adds one optional field, `user_profile_id`: the ID of the user profile that the accessed or preserved data was created under. When the field is present, the canonical JSON has 12 keys, and the new key sorts between `type` and `workspace_id`, as this fragment shows:

```
"type":"anthropic_access","user_profile_id":"uprof_01H7Z9W1CEpdPaGUP2rbg1XD","workspace_id":"wrkspc_01PaGUP2rbg1XDh7Z9W1CEpd"
```